**So my agent in Claude Managed Agents produced a report during its session, which is great, but how do I actually get the thing onto my laptop?**

Files that the agent writes to `/mnt/session/outputs/` during a session are retrievable through the `/v1/files` endpoints. Retrieval takes two steps over raw HTTP. First, list the files associated with the session. Then download each file you want by its file ID.

```bash
# 1. List the session's files
curl "https://api.anthropic.com/v1/files?scope_id=$SESSION_ID" \
  -H "x-api-key: $ANTHROPIC_API_KEY" \
  -H "anthropic-version: 2026-10-21" \
  -H "anthropic-beta: managed-agents-2026-04-01"

# 2. Download one file
curl "https://api.anthropic.com/v1/files/$FILE_ID/content" \
  -H "x-api-key: $ANTHROPIC_API_KEY" \
  -H "anthropic-version: 2026-10-21" \
  -o downloaded_file.txt
```

The listing call sends the Managed Agents beta header, and the download call does not.